Recovering the size of the image Claude actually processed takes no new code if you already calculate pre-resize targets for the Claude API. The inputs are the same: the pixel width and height you uploaded, plus the edge limit and visual-token limit of the resolution tier of the model you called. The Python helper that turns them into the processed size is `resized_size`, which runs in your application. It returns the largest aspect-preserving size within both limits, or the input size when the image already fits.

```python
# resized_size(width, height, max_edge=1568, max_tokens=1568) -> (width, height)
print(resized_size(1075, 1520))  # (924, 1307) on the standard tier
```

That result is what you divide Claude's returned coordinates by when rescaling.